The `session` skill, which runs fixed-length study sessions in the law-student plugin of Anthropic's claude-for-legal repository, loads a configuration file as its second step, after parsing the subject and question count:

```
~/.claude/plugins/config/claude-for-legal/law-student/CLAUDE.md
```

From that file it takes three things about the student: the jurisdiction, the exam format and the weak subjects.